**Resumable Messages and short responses**

Resumable Messages, in beta on the Claude API, is intended for long responses. A short response might not get a resumption token, the value that a client sends back so that Claude continues a paused turn. An application that enables the feature therefore can't assume that every response includes a token, and it should check for one before trying to resume.